When someone using the Claude for Manufacturing plugin asks "which systems can you reach", the setup steps in the reply are meant to be quoted exactly, not paraphrased. That rule also binds four skills: `onboarding`, `custom-connector`, `design-space-explore` and `rfq-to-quote`. The wording they quote has one table row each for Microsoft 365, Oracle NetSuite, Infor M3 and Autodesk Fusion, the four supported connectors, and the plugin's README carries identical text. The table they draw on lives in `known-systems.md`, a reference file belonging to the `custom-connector` skill.